A graduate program coordinator wants to recommend AI training to life science researchers and needs an outline to paste into an email. AI Fluency for Scientists, a beta course on Claude Academy, is organized into six sections, in this order:

1. Lay the groundwork
2. Give AI the context and goals it needs
3. Build good habits for working with AI
4. Learn to work agentically
5. Find the edge of Claude's evolving capabilities
6. Set benchmarks for the progress that matters to you

The sequence begins with planning how to collaborate with AI and what data to share. It then moves through context, working habits and handing over whole workflows, and it ends with a repeatable way to measure whether AI is improving at the researcher's own tasks.